# A Pairing Session: Getting a Claude Session Call Under an Application Span (TypeScript)

Two engineers were adding OpenTelemetry tracing to a tool that sends events to a Claude session through the beta `client.beta.sessions` methods of the Anthropic TypeScript SDK.

**Ines:** I want the Claude work to show up inside our own trace. How do I connect them?

**Tomas:** Make the SDK call while one of your spans is active. You end up with three levels: your span contains the SDK span, and the SDK span contains the Claude API span.

**Ines:** What makes my span active?

**Tomas:** `startActiveSpan`. Ask for a tracer by name, then await the call in the async callback. Here `client` is the Anthropic client and `session` is one we already have.

```typescript
import { trace } from "@opentelemetry/api";

const tracer = trace.getTracer("my-service");

await tracer.startActiveSpan("summarize_issues", async (span) => {
  try {
    await client.beta.sessions.events.send(session.id, {
      events: [{ type: "user.message", content: [{ type: "text", text: "Summarize the open issues" }] }],
    });
  } finally {
    span.end();
  }
});
```

**Ines:** Why does `span.end()` go in `finally`?

**Tomas:** That way the span ends whether the send succeeds or throws.

**Ines:** Is the wrapper enough for nesting?

**Tomas:** Startup code also needs a context manager, the piece that tracks the active span. It comes from `@opentelemetry/context-async-hooks`, and `context` comes from `@opentelemetry/api`:

```typescript
context.setGlobalContextManager(new AsyncLocalStorageContextManager());
```

**Ines:** So the context manager lets SDK spans nest under ours, and `summarize_issues` becomes the parent of this call's SDK span.

**Tomas:** Yes, with the API span one level below that.